**Admin API: three things it does with API keys**

For API keys, the Admin API on Claude Platform supports three kinds of operation, all on keys that already exist. It can read them, it can rename them, and it can change their status. Creating a key is not among its capabilities. Each new API key is made in the Claude Console (`platform.claude.com`), and only after that can Admin API calls inspect or update it.